A developer defining a changelog-writing agent for a photo editing app wants it to use GitHub's hosted tools, such as opening pull requests. He is hunting for the place in the agent definition where the GitHub login goes.

In Claude Managed Agents (beta), the agent declares the GitHub MCP server with no auth. The `mcp_servers` entry names the server, and an `mcp_toolset` entry in `tools` refers to it by that name, alongside the `agent_toolset_20260401` toolset. In TypeScript, with `claude-opus-5-6`:

```ts
const agent = await client.beta.agents.create({
  name: 'GitHub Agent',
  model: 'claude-opus-5-6',
  mcp_servers: [
    { type: 'url', name: 'github', url: 'https://api.githubcopilot.com/mcp/' },
  ],
  tools: [
    {
      type: 'agent_toolset_20260401',
      default_config: { enabled: true, permission_policy: { type: 'auto' } },
      configs: [
        { name: 'web_fetch', enabled: false },
        { name: 'web_search', enabled: false },
      ],
    },
    { type: 'mcp_toolset', mcp_server_name: 'github' },
  ],
});
```

The OAuth credential arrives later, in a vault attached to each session through `vault_ids`.